Team templates, sharing and permissions, and realtime collaboration are the means of organizing work that one design plugin's Claude marketplace listing offers to teams. The same listing claims that thousands of teams trust the product, ranging in size from small businesses up to large enterprises. Both statements are made by the listing for Moda - Slides and Designs.